Until now, a study-abroad app has only answered students' questions in chat. The next update lets `claude-opus-5-6` open university websites and fill in inquiry forms, and the product manager proposes switching it on quietly for everyone.

That capability is the browser use tool (`browser_toolset_20260801`), and a silent rollout skips a step. Before enabling browser use in a product, inform end users of the relevant risks and obtain their consent. It brings risks that standard Claude API features don't, because Claude reads and acts on live pages from the open web. Any page may contain text written to manipulate it, and its actions can have real effects.

So the app explains those risks to each student and leaves browsing off until the student agrees. Consequential actions, such as sending a message or accepting terms, still need a human's confirmation before each call.